**Worked example: two issue-tracker calls on either side of 8 MiB**

A team runs a self-hosted Claude Managed Agents server (access is granted on request through an Anthropic account team). One of its agents uses an issue tracker through a Model Context Protocol (MCP) server, which supplies tools for working in that system. The host is already on the allowlist in the server's settings file, and the team has not changed any size setting:

```yaml
mcp:
  allowed_hostnames:
    - mcp.example.com
```

*Call 1: a search that returns 6 MiB.* Six mebibytes is under the ceiling, so the response is accepted, and it fits within the 8 MiB that the self-hosted server stores for a tool result. Storage is not the same as visibility, though. Long results are shortened, which means the agent's model might see only a portion of those 6 MiB. If the ticket the user asked about is in the part left out, the agent may never encounter it even though the call succeeded.

*Call 2: an export that returns 11 MiB.* This response crosses the limit, and the self-hosted server refuses it, as it does any MCP response larger than 8 MiB. The model does not get a trimmed version of the export. An error takes the place of the tool's result, and none of the exported tickets reach the model.

The two outcomes look different from the agent's side. Call 1 yields real data that may be incomplete, while Call 2 yields an error message and no data. A team planning which tracker operations its agents rely on should account for both cases: oversized responses fail outright, and large responses under the limit may be read only in part.